`platform.claude.com/spending/rate-limits` is the address of the Claude Console's Rate limits page, where an organization can look up its Claude API usage tier and its current limits. The tier shown there needs care on two platforms. For Claude Models on Google Cloud (Anthropic managed) and for Claude Platform on AWS, the page reads **Custom tier** for every organization, regardless of the usage tier the organization is actually on.